A user may want what Claude remembers in a Claude Cowork project to stay apart from their ordinary chats. That takes a change, because a classic Cowork project otherwise shares memory with the chats the user has outside of projects. To separate the two, the user opens the project's page, looks under Memory, and switches off "Use account memory".